**The smallest request that combines notes with clearing**

Dropping old tool results while Claude keeps notes in memory files requires both features in a single Claude API request. No trigger or keep settings are necessary, as this Python call shows:

```python
client = anthropic.Anthropic()

response = client.beta.messages.create(
    model="claude-opus-5-6",
    max_tokens=4096,
    messages=[{"role": "user", "content": "Continue our conversation..."}],
    betas=["context-management-2025-06-27"],
    tools=[{"type": "memory_20250818", "name": "memory"}],
    context_management={"edits": [{"type": "clear_tool_uses_20250919"}]},
)
```

Context editing is in beta, hence `context-management-2025-06-27`. The `tools` entry declares the memory tool, type `memory_20250818`, and the one-key edit selects tool result clearing, `clear_tool_uses_20250919`. Claude Opus 5.6 gets no API warning before clearing, so check that its notes are saved in time.